**How to Choose Between Background Work and Full Control on a Mac**

These steps apply to Claude's computer use, the beta feature for Pro, Max, and Ultra plans that lets Claude click, type, and open apps from Claude Cowork or Claude Code in the Claude Desktop app.

1. **Check the macOS version.** On macOS 15 or later, Claude works in background windows by default. Your pointer and keyboard stay yours, and Claude generally waits if you are in the middle of typing. The first time a task needs the full screen in each session, Claude asks permission before taking over.

2. **Check which interface you have.** If the message box no longer shows "Chat" and "Cowork" options, you have the new Claude experience, which combines chat and Cowork, and some steps may look different. It is rolling out to Pro, Max, and Ultra plans. On Team plans (in beta) and Enterprise plans it is available where Chat and Cowork unified is turned on, though Team and Enterprise plans don't have computer use at this time.

3. **Switch modes if you want Claude to take over the screen.** Open the Computer use section in Settings > Capabilities. If it isn't there, look in Settings > System under This computer. Set "How Claude uses the apps you allow" to "Full control."

4. **Prepare the machine before stepping away.** Claude continues working while you are gone, provided that the computer is on and awake and the Claude Desktop app remains open.

5. **Review the result.** Computer use may struggle with complex multi-step workflows, so a complicated task sometimes needs a second try.